To keep its report tables current, a TRES Finance skill for Claude Code has Claude draft a new table row (report name, `exportFormat`, trigger query, required params) and surface it to the user after a previously unlisted report reaches `DONE` cleanly. As a shorter-term measure, the trigger query, `exportFormat`, variable types that worked and required filters are stored through the MCP `memory` tool. The skill that prescribes both steps is tres-report-create, in the TRES Finance plugin.